"Ship your first Managed Agent", a workshop at Code w/ Claude 2026, was described as a session in which attendees would build and ship a working incident-investigator agent on Anthropic's Managed Agents platform. The description listed the steps: define an Agent, an Environment and a Session, stream events, and wire up custom tools. All of this was to be done in six functions.